**Our app chooses a prompt cache duration per request. Is changing it mid-conversation equally harmless in both directions?**

No. Shortening is safe, and lengthening is expensive. Anthropic tested both directions on October 21, 2026, on the Messages API with Claude Fable 5.1, Claude Opus 5.5, Claude Sonnet 5.5 and Claude Haiku 5.5.

In a conversation cached at the 1-hour duration, a 5-minute request read the whole cached prompt and wrote only the turn it added, in 12 of 12 trials. In a conversation cached at 5 minutes, the first 1-hour request that added a turn got no cache read at all. It wrote the entire prompt again at the 1-hour write price, in 55 of 55 trials.